**Withheld content in a Managed Agents response**

When Anthropic model policy withholds part of an agent's response in a Claude Managed Agents (beta) session, a placeholder stands in for it, named `BetaManagedAgentsRedactedBlock`. Code that reads the agent's replies therefore cannot assume that every item is text, since the response's `content` array may hold either text blocks or these redacted blocks. The event that delivers the response has the type `agent.message`.